At a drone mapping startup, a rule auto-closes every stand-in record once the missing sign-off turns up. The developer wants to know which closure should still reach a person.

The case is a row 9 placeholder in the Claude Compliance API's daily Security posture check. You store one when the newest Activity Feed activity is `attested`, `changed`, or `renewed` with `accepted_risk`, while the Security posture endpoint returns `attestation` `null` and a `status` of `passed`, `matches_profile`, or `exceeds_baseline`. The verdict then is Expected, and nothing more is flagged for that control while the placeholder is unresolved.

If a later run shows the attestation as `failed_check_accepted_risk`, the placeholder resolves, and the risk is now in effect. Flag it for review once at that point, and do not repeat the flag on following runs.